**Launch checklist: adding a route to a Claude Enterprise MCP tunnel**

A route tells the MCP tunnel's proxy, which runs in your network, the internal host and port of an MCP server that Claude should reach. Clear these four items before you create one.

- [ ] **The scheme is chosen.** The proxy decrypts each request before passing it on, so an `http://` route carries it to the MCP server with no encryption. If your network needs encryption past the proxy, pick `https://` and add the CA (certificate authority) setting that such routes need in the proxy settings.

- [ ] **Every path on the port is accounted for.** The route will expose all paths on its host and port, whether or not they belong to the MCP endpoint. Require authentication on each of them. OAuth metadata, token, and registration endpoints are the exception and can stay open on that port.

- [ ] **The audience is enforced on the server.** Once the route exists, Claude can call it for any member of the organization. If a build-status server is meant for the platform team alone, the server's own access rules have to say so.

- [ ] **Credentials bound for Anthropic are listed.** Note any secret that you will send to Anthropic for this server, such as a token for the MCP server or an OAuth client secret. Anthropic's content delivery network (CDN) can read a credential sent that way. The tunnel's TLS session, which runs from Anthropic to your proxy, doesn't prevent it, and neither does an `https://` route, which applies only to the hop after the proxy.